A clinic administrator, Kofi, is explaining the new tools to students and gets two questions: will it submit our motions to the court, and will it text us when something is due?

For the /deadlines skill in the legal-clinic plugin (anthropics/claude-for-legal), both answers are no. The skill tracks dates only. It does not file or serve anything, and filing happens outside the plugin. It also does not auto-notify: there are no scheduled notifications, and the report surfaces warnings when someone invokes it rather than pushing them out.

The skill mentions that a scheduled cron job could be added later, but says this would need explicit professor opt-in per clinic. Kofi tells students to file through their usual channels and to run `/deadlines` to see warnings.